**`updated_at` on a Plugins API plugin**

`updated_at` on a Claude Enterprise Plugins API plugin object moves in three cases: when the served version (the one members receive) changes, when the plugin becomes pinned, and normally when a new version is stored. A waiting version, one that is stored but has yet to become the served version, is the exception. It moves `updated_at` when it becomes served, and not necessarily at storage time. Edits to installation settings, edits to shares, and a change to `content_scan` alone leave `updated_at` untouched.